A two-person studio inherited a multi-turn concierge bot for a coworking space. Its loop resends everything on each turn, and neither developer knows where to mark the reusable part of the prompt. The feature they need is prompt caching, where cache breakpoints mark the prefix that later Claude API requests can read back.

The Claude API skill has a `cost-optimize` command, and it produced the caching configuration Anthropic used for the tau2-bench retail harness, which as shipped also sends the whole conversation uncached. Its layout was one breakpoint on the system prompt and one on the latest message.

Anthropic measured that configuration on September 8, 2026, with Claude Sonnet 5 at default effort over 114 tasks. Cost per task dropped from $0.223 to $0.062 USD. The pass rate moved from 79.2% to 76.0%, within the spread of identical cached runs.